**Q: I've run engineering teams for years, and I figured the main expense of AI-assisted development was token spend, or maybe paying for a better model. Does the CodeRabbit webinar on Claude agree?**

It disagrees. "Plan First, Ship Faster: How CodeRabbit Built Agent Orchestration on Claude," an on-demand webinar on claude.com, argues that the biggest cost of AI-assisted development is neither tokens nor model quality. It names rework caused by misaligned intent, where an agent builds something other than what the developer meant and the work has to be redone. The webinar's page grants that AI coding tools helped engineering teams ship faster, then adds that "faster doesn't mean aligned." CodeRabbit responded by building an orchestration layer on Claude that produces structured, reviewable plans before coding agents start executing.